**Allow API keys to perform sensitive actions**, a Security setting in the Claude Console, carries a specific risk. Once it is on, a person who finds a leaked API key can perform the Admin API's sensitive actions too. Those are the requests that can change who has access to the organization, weaken its protections, or move its data, and by default no API key can send them.